An account on a tier below Diamond cannot be used to bring Helium 10 keyword, ASIN, campaign or profitability data into Claude, because lower-tier accounts are not supported. Only an active Diamond plan meets the requirement. This restriction applies to the Helium 10 plugin, listed in the plugins section of the Claude marketplace.